Graham manages the engineering department's role in a Claude Enterprise organization. He sees one row whose name ends in "all" and writes "has everything, every model too" in his handover notes.

That note overstates the grant. The row came from the Claude API's List RBAC Role Permissions endpoint (beta, Claude Enterprise organizations only), and its `action` is `capability_access_all`, a blanket capability-access mode on an `organization` resource. It grants every product-feature entitlement, such as `chat`, with one exception: `inference_hooks_inspection`, which a role holds only through its own permission row. The blanket mode also grants no model-access entitlements.

To correct his notes, Graham searches the role's permissions for a separate row carrying `inference_hooks_inspection`; without that row, the role lacks it. He also removes the remark about models, because `capability_access_all` does not provide model access.